Enterprise Managed Auth (EMA) lets an organization on a Claude Team or Enterprise plan connect its users to an MCP connector without an OAuth consent screen, a feature Claude calls auto-connect. For an MCP server behind an MCP tunnel, auto-connect works only when the authorization server is on that same tunnel. Both the `issuer` and the `token_endpoint` in the authorization server metadata must use a hostname on the connector's tunnel domain. If either one is outside that domain, Claude refuses the sign-in.